RBI and RBS type definitions ship with the Anthropic Ruby SDK as `*.rbi` and `*.rbs` files, and they are non-runtime files. The `anthropic` gem follows SemVer (semantic versioning) conventions, with one stated clarification about these files: improving them is considered a non-breaking change. A release whose types for Claude API parameters or responses have been improved is not, for that reason, a breaking release.